"Scheduled tasks are off for your organization" and "Routines are off for your organization" are two wordings of one message from claude.ai that Claude Code users can see. Both mean cloud scheduled tasks are off for your organization, so you can't create or run them. Local settings, environment variables, and CLI flags can't turn them on. Ask your Team or Enterprise Owner whether they can turn on the toggle labeled **Scheduled tasks** at **Organization settings > Capabilities > Remote sessions** (https://claude.ai/admin-settings/capabilities).